Turning traces back on for an Anthropic OpenTelemetry destination requires stating it in the Terraform configuration. Dropping the setting leaves the destination's existing value in place, and the default of true applies at creation. Null is not an accepted value. In the Anthropic Terraform provider, the switch is `enabled` within `traces` on `anthropic_beta_telemetry_destination`.

```terraform
resource "anthropic_beta_telemetry_destination" "example_beta_telemetry_destination" {
  endpoint_url = "https://gateway.example.com"
  workspaces   = { all = {} }
  traces       = { enabled = true }
}
```